**Q: Our MCP SDK passes every conformance test. I assumed that alone makes it Tier 1 material. Is there paperwork too?**

Passing tests is only part of it. A Tier 1 Model Context Protocol (MCP) SDK also needs a stable release with clear versioning, meaning idiomatic versioning patterns plus a documented breaking-change policy. Its documentation must be comprehensive, with examples for all features. The maintainers have to publish a dependency update policy as well as a roadmap. That roadmap is a set of concrete steps and work items tracking implementation of the required specification components, which are the non-experimental features and the optional capabilities. Tier 1 also carries deadlines for new protocol features, issue triage and critical bugs.